# Glossary: Foundation Terms for Life Sciences AI

These entries follow the usage of Anthropic's Enterprise AI Transformation Guide for Life Sciences.

**"Lay the foundation."** This is the title of the guide's Step 1, which treats AI adoption as starting with deliberate groundwork. The step explains how to define strategy around life sciences use cases, how to align scientific, regulatory and technical stakeholders, and how to set up governance that satisfies GxP, FDA and EU AI Act requirements.

**GxP.** The abbreviation refers to Good Practice. Software supporting regulated development and manufacturing must meet GxP expectations.

**21 CFR Part 11.** This requirement applies to that same software for its electronic records and signatures. Meeting it together with GxP means, in practice, validated systems, controlled changes and complete audit trails.

**ALCOA+.** These are the principles that the guide says data integrity should meet in such regulated systems. Their purpose is that records stay attributable, legible, contemporaneous, original and accurate.

**Compliance and quality teams.** These stakeholders ensure GxP and regulatory adherence, and the guide lists them among the groups whose support an AI program should secure.

**Compliance from day one.** The phrase summarizes the guide's advice on architecture. Because life sciences AI governance faces frameworks unknown to other industries, compliance should be designed in at the outset; retrofitting it after deployment is expensive and at times impossible without a rebuild.